On the wall of a beekeeping-newsletter startup hangs a sticky note: "7,000 characters = 2,000 units." The team wrote it for English issues sent to an earlier Claude model. They now plan Polish and Korean editions and a switch to a newer model.

The units are tokens, the smallest pieces that a language model works with, and the note's arithmetic assumes approximately 3.5 English characters per token. That ratio describes Claude models from before the newer tokenizer, which Claude 4.7 and later models and Claude Mythos Preview use. How many characters a token represents depends on the model and on the language, so both planned changes take the note outside its range. On the newer tokenizer, the same text produces approximately 30 percent more tokens. The team should measure each edition with token counting, using the model that they intend to run.